"Where should each project's preferences go?" A freelance developer asks this while building a Claude Code plugin that he will use in several client projects, each needing different options.

The plugin-settings skill, one of seven skills in the plugin-dev toolkit in anthropics/claude-plugins-official, gives a fixed location. The settings file sits in the `.claude/` directory under the project root and is named after the plugin:

```
project-root/
└── .claude/
    └── plugin-name.local.md
```

A plugin called `my-plugin` therefore uses `.claude/my-plugin.local.md`. Because the file lives inside the project, the configuration is per project. The skill says to match the plugin name exactly, to avoid any directory other than `.claude/`, and to keep the `.local.md` suffix, since a plain `.md` file might be committed. The file is user-managed and should be covered by `.gitignore`.